**`tags[0]` is the primary grouping key**

`tags` on a `results.jsonl` row is an ordered list, and its first element, `tags[0]`, serves as the primary grouping key in the `/claude-api hillclimb` workflow for improving a Claude-powered app against a fixed eval.

```json
{ "prompt": "...full prompt text...", "tags": ["topic-a", "hard"] }
```

This case is grouped under `topic-a`; listing `hard` first would make that the key instead. The neighboring `prompt` field should contain the complete prompt text, because the report displays it.